**Questions and answers for an advisor reading an alts brief**

An alts brief is the meeting document on a household's alternative investments that Claude prepares under the alts-brief skill, in Anthropic's Claude for Financial Advisors plugin.

*Which part matters most?*
The flags. The skill calls them "the point of the brief" and sets out five in its Step 4: cash needed for upcoming capital calls, alts % against the target in the investment policy statement (IPS), concentration, unfunded concentration, and stale as-of data.

*Why does a flag appear with no result beside it?*
Its input was missing. The skill gives three examples: no IPS target, no cash balance, no as-of date. In those cases Claude is instructed to keep the flag on the list and say what it lacked. Dropping it would suggest that nothing is wrong, when in fact the check could not be run.

*Why is there no platform disclaimer at the bottom?*
The skill keeps every platform's disclaimer, terms and disclosure text out of the brief in any form, including quotation, paraphrase and summary. Platforms revise their terms when they choose, and a copy in the brief could go out of date.

*Does that change if I upload a statement myself?*
It does not. The disclosure pages of a statement or export handed over by the advisor fall under the same rule.

*Can Claude draft a disclaimer or reuse one from an earlier brief?*
The skill rules out both. Claude is told never to write disclaimer text itself and never to carry wording forward from another brief.